**Managing calling plans on a Zoom Phone common area**

Putting calling plans on a Zoom Phone common area and removing one are authorized by two different granular OAuth scopes. Assignment uses `phone:write:common_area_calling_plan:admin` or `phone:write:common_area_calling_plan:master`, while unassignment of a plan uses `phone:delete:common_area_calling_plan:admin` or `phone:delete:common_area_calling_plan:master`. Both pairs appear in the Common Areas table of the granular scopes reference in the partner-built Zoom plugin, found in anthropics/knowledge-work-plugins.